**Geordie AI and the Claude Compliance API**

Geordie AI is an agentic security and governance platform with existing coverage of the Claude suite, including Claude Code and Claude Cowork. Its integration with Anthropic's Claude Compliance API extends that coverage across the full Claude Enterprise deployment surface. Security and compliance teams get a single, coherent view of every Claude use case and activity across the enterprise, along with the visibility and controls to govern it. The Compliance API lets outside platforms monitor Claude activity.